Amara built a terminal helper for her writing group that asks Claude for feedback on drafts through Google Cloud. Members complain that the screen sits blank until the whole answer arrives, and she has added a spinner to hide the wait.

Streaming lets the text appear as it comes in. The `AnthropicGoogleCloud` client in the Anthropic Python SDK offers `client.messages.stream(...)`, which is used as a context manager in a `with` statement. The stream's `text_stream` yields pieces of text, and printing each with `end=""` and `flush=True` shows them right away on a continuous line:

```python
from anthropic import AnthropicGoogleCloud

client = AnthropicGoogleCloud(
    project="your-gcp-project",
    location="us-central1",
    workspace_id="wrkspc_...",
)

with client.messages.stream(
    model="claude-haiku-5-5",
    max_tokens=1024,
    messages=[{"role": "user", "content": "Hello!"}],
) as stream:
    for text in stream.text_stream:
        print(text, end="", flush=True)
```